**Starting a fresh deployment on its first issue**

To try a newly deployed fork on its first issue, begin with `make reset` (after confirming that `GITHUB_REPO` names your repository, because the reset closes issues and deletes branches there). Next, open an issue on the target repo, then react to it with 🚀 from one of the accounts in `AUTHORIZED_APPROVERS`, the variable listing approver usernames. Finally, pass the issue number to the "Agent Builder" workflow with `gh workflow run "Agent Builder" --repo <GH_OWNER>/<GH_REPO> -f issue_number=<N>`. That order is the first-run procedure in LEARNINGS.md of the Long-Horizon Coding Agent demo, Anthropic's archived re:Invent 2025 repository.